Before turning on prompt reuse for a recipe-planning chatbot, its developer wants to fill in a line in the project README: does speeding up repeated prompts mean Anthropic starts keeping the text of the chats?

The feature in question is prompt caching on the Claude API, and it is eligible for zero data retention (ZDR). Eligibility covers both ways of enabling it: automatic caching, with one top-level `cache_control` field, and explicit breakpoints, with `cache_control` on individual content blocks. Restrictions apply to Covered Models.

Anthropic does not store the raw text of prompts or of Claude's responses, with two kinds of exception. One is when a model's own data retention requirements apply. The other is when storage is needed to comply with law or combat misuse. The README line can state the rule together with those exceptions.